**What actually drives the cost of a dream? I assumed a flat fee per job.**

Billing is by token. A dream in Claude Managed Agents (research preview) reads a memory store along with 1 to 100 past session transcripts, and you pay the standard API token rates of the model you selected for that dream.

That leaves three things to watch. The model sets the rate. The number of input sessions and the length of those sessions set the volume, with cost rising roughly linearly in both. Ten long transcripts can therefore cost more than ten short ones on the same model. Treat the linear relationship as an approximation for planning, and read the dream's `usage` field for the exact token totals.